**`.credentials.json` and Claude Code's sign-in files**

`.credentials.json` is one of Claude Code's sign-in files, which were the subject of two changes in Claude Code 2.1.326 (November 16, 2026). Claude's file tools were changed to refuse writes to these files. The Bash permission check was changed to ask before more commands reach them. The file tools refuse outright, while the Bash check asks.